Farid's developers say that Claude Code responses drop whenever the stream pauses for a while. His company's proxy service for Claude Code was built long ago, and it sends requests to an upstream provider other than Anthropic's own API.

He should check the version of his Claude apps gateway. On every upstream except `provider: anthropic`, the gateway writes a server-sent events (SSE) `ping` once a stream has been silent for about 15 seconds. Gateways older than v2.1.229 send nothing during quiet periods on those upstreams, which leaves the load balancer looking at an idle connection.

Farid has two remedies: update the gateway, or raise the load balancer's timeout. The `provider: anthropic` upstream behaves differently, because there the Claude apps gateway passes through the pings that the Anthropic API itself sends.